Some software has no way to sign requests with AWS credentials, yet it still needs to reach Claude in Amazon Bedrock. Signing with temporary AWS credentials is what AWS recommends wherever it can be done, so the unsigned route comes after Bedrock service roles and IAM assumed roles in preference. The credential for that route is a bearer token, which AWS calls an Amazon Bedrock API key.